**Q: My understanding is that the NIH Genomic Data Sharing Policy, as the clinical-trial-protocol skill's template describes it, reaches beyond human data. Is that so, and what counts as large-scale?**

Yes, it covers both. The example text in `FDA-Clinical-Protocol-Template.md`, from the clinical-trial-protocol skill in Anthropic's anthropics/healthcare repository, says the policy applies to all NIH-funded research that generates large-scale human or non-human genomic data, and also to the use of these data for subsequent research. Large-scale data include genome-wide association studies (GWAS), single nucleotide polymorphism (SNP) arrays, and genome sequence, transcriptomic, epigenomic and gene expression data. The template's list of required policies includes this one with the condition "if applicable."